**I'm fairly new to using plugins with Claude. If I add the Eedi one, what would I actually be able to do with it for my math classes?**

Eedi's listing in the Claude marketplace names three uses for the Eedi plugin. First, you can quickly find math questions that are aligned to your topics and standards. Second, you can build sets of quizzes. Third, you can reveal student strengths and misconceptions. The questions involved are what Eedi calls Diagnostic Questions, which the listing says go beyond right and wrong to reveal student thinking. All of these uses are as the listing describes them.